Two Agent Skills in one workspace can share a label in the current Claude Skills API, and that label can run to 255 characters. Supply none and the `SKILL.md` `name` provides it. The field is called `display_name`. Requests that still carry the `skills-2025-10-02` beta header follow stricter rules, a 64-character maximum and per-workspace uniqueness, under the older field name `display_title`.